**How `getZoomClient` requests a token**

`getZoomClient(accountId, clientId, clientSecret)` is a Node.js example function in the Zoom Plugin's API Architecture reference. It starts by base64-encoding `clientId:clientSecret` and POSTing to Zoom's OAuth token endpoint with that value in an `Authorization: Basic` header. The body is form-encoded and uses the `account_credentials` grant type together with the account ID.

```javascript
const credentials = Buffer.from(`${clientId}:${clientSecret}`).toString('base64');

const tokenRes = await fetch('https://zoom.us/oauth/token', {
  method: 'POST',
  headers: {
    'Authorization': `Basic ${credentials}`,
    'Content-Type': 'application/x-www-form-urlencoded'
  },
  body: `grant_type=account_credentials&account_id=${accountId}`
});
```